The uploaded files decide what a new plugin in a Claude Enterprise organization is called and how it is described. The Plugins API reads those values from the upload and returns them as `name`, `display_name`, `description`, and `manifest_version` on the plugin that `POST /v1/organizations/plugins` creates. The scan result comes later. With content scanning on, the create response has `content_scan.status` set to `processing`, and both `assessment` and `reason` are still `null`.